**Jumping from the slide to its settings**

A marketing coordinator building a pitch deck keeps pressing Tab, hoping to reach the toolbar, but she only moves among the objects on her slide.

On a slide in Claude Slides, Tab doesn't leave the slide. The key she needs is F6. The Claude Slides and Claude Design editors are divided into areas, such as a toolbar, the slide or the canvas, and the properties panel. F6 moves to the next area, and Shift+F6 moves to the previous one.

Cmd+F6 (Ctrl+F6 on Windows) works in place of F6, with or without Shift, which helps in browsers that keep F6 for their own toolbars. Both editors are available on Free, Pro, Max, Ultra, Team, and Enterprise plans, with Enterprise turning on by default on October 15, 2026. Editing happens in Claude on the web or Claude Desktop.